# Sequence: from an unclear result to a ticked item in `PLAN.md`

This is the order of events in step 4 of Anthropic's single-agent-loop-kit skill when a subagent has been made into a tool for the main agent and the eval comparison is inconclusive.

**First, the result is classified.** The skill labels it unclear when three conditions hold together: the variant is worse by a single rep (one repeated run), the task never calls the tool, and the trace shows no cause.

**Second, the recommendation is written.** For an unclear result it is more reps, following "When a result is unclear" in `SKILL.md`. The other available recommendations are keep, fix and revert, and each comes with its reason. The same part of the check-in names the next worklist item and gives its token estimate from the baseline, produced by `estimate.py` and placed beside what the current run used.

**Third, the person is asked one question:** "Keep it and go on to <next item>? keep and go on / keep and stop / fix / revert".

**Fourth, the decision is recorded.** After the person decides, the item is ticked in `PLAN.md` with the numbers and their decision.

**Later, the leftover problems are revisited.** Step 4 also has `PLAN.md` list what the tool arrangement does not fix, to be reviewed at a point such as the next model upgrade. Among the entries: calls still return summaries, which lose detail; each call adds latency because it is a nested model loop; and the main agent reads the whole structured result, which is usually larger than the summary it replaced.